**No nested teams**

Nested teams are not supported in Claude Code agent teams. In this experimental feature, one session acts as the lead and the other Claude Code instances are teammates, each with its own context window. Teammates cannot spawn teammates of their own, and only the lead can manage the team. The restriction is one of the feature's current limitations.